Some Claude API requests must include the `anthropic-workspace-id` header, while others may omit it. The difference lies in the personal or service account Developer API key being used. A key limited to one workspace has only one place to work, so the header is optional, though if sent it must name that key's own workspace. A key valid in several workspaces needs every Claude API request to identify one. These two options are the key's possible scopes: one workspace, or the organization.